**Q: How does Anthropic's contract-review example handle a clause where the vendor gets to use customer data to improve its product?**

It marks the clause yellow, meaning negotiate if possible. In the worked SaaS example for the Small Business plugin's contract-review skill, the customer grants the vendor a non-exclusive, worldwide license "to use, process, and analyze Customer Data to improve Vendor's products and services." The concern raised for the fictional consulting firm is that this can cover client project data and may conflict with the firm's client confidentiality obligations. The recommendation is to restrict the license to aggregated, anonymized usage, with this suggested wording: "...limited to aggregated, de-identified data and expressly excluding any Customer Data that identifies Customer's clients or projects."